# A Python guard for trimming thinking blocks from Claude API history

Under preserved thinking, the Claude API checks each replayed `thinking` block, whose `signature` records the conversation and the previous thinking block. A client may still omit thinking, within limits. The Python function below is application code that vets a trimming plan before a request is built. Thinking blocks are numbered in the order they were produced.

```python
def check_plan(kept, dropped_earlier, adjacent_groups, awaiting_result):
    kept = sorted(kept)
    if kept and kept != list(range(kept[0], kept[-1] + 1)):
        return "gap in the middle"
    if set(kept) & set(dropped_earlier):
        return "restores a removed block"
    for group in adjacent_groups:
        if 0 < len(set(group) & set(kept)) < len(group):
            return "splits adjacent thinking blocks"
    if not set(awaiting_result) <= set(kept):
        return "strips a turn with a pending tool_use"
    return "ok"
```

The first test demands an unbroken run of the original sequence. Removal from the start (oldest first), from the end, or of every block is allowed; the model loses that reasoning, while the retained blocks remain valid. A hole in the middle invalidates each thinking block after it.

The second test refuses to reinsert a block that an earlier request left out, because doing so invalidates the blocks generated while it was missing.

`adjacent_groups` lists thinking blocks that share a turn with no other block between them. The API checks such blocks together, so the plan must drop the whole group or none of it.

`awaiting_result` holds the thinking of any assistant turn whose `tool_use` has not yet received its `tool_result`. That turn should retain its thinking.